**Q: I use most of my claude.ai connectors in Claude Code, but one keeps getting in the way. Is it all or nothing?**

No, there are two ways to handle a single connector, provided it's one that Claude Code fetches itself from claude.ai (terminal, VS Code, JetBrains and Agent SDK sessions).

To block specific connectors, add them to the `deniedMcpServers` list, the denylist for MCP servers. The others remain available.

For a lighter touch, run `/mcp` and toggle the connector on or off. That toggle applies to the current project only, so the connector's state in your other projects doesn't change.

The all-at-once option is the `disableClaudeAiConnectors` setting, which you don't need here since you want to keep the rest.